Bogdan fixed the email mappings for Claude in Google Workspace and ran a full sync, yet new logins at his engineering company now fail with an out-of-seats error. The member list on their Enterprise plan seems to hold accounts under addresses nobody signs in with.

Those are probably ghost accounts: seats that SCIM provisioning originally created with the wrong email during the SSO/SCIM mismatch. They may still exist after the fix and keep occupying seats. If they fill all contracted seats, new logins fail with the out-of-seats error. Bogdan contacts Claude's Support team to deprovision the ghost accounts, which frees those seats. Once they are removed, people with the corrected email may need to be re-invited or re-provisioned. The same cleanup can be needed in a Console organization that provisions through SCIM.